**Keeping a site's future content out of Anthropic's training datasets**

A site owner who wants future materials left out of Anthropic's AI model training datasets sends that signal by restricting one specific crawler. The signal concerns the site's future materials. The crawler in question gathers web content that might contribute to training Anthropic's generative AI models, with the aim of making them more useful and safer. Its name is ClaudeBot, and it is distinct from Anthropic's other two robots, Claude-User and Claude-SearchBot.